**`terminated` threads remain in the thread list**

`terminated` is the status of an archived thread in a Claude Managed Agents session (beta). Such threads still appear when the session's threads are listed, which lets a client total the usage of a workflow run, one execution of an agent-written program, after it has finished. Token counts and `list_cost` can both be summed over those threads. A `list_cost` sum has two caveats: session runtime isn't in it, and every thread's figure was rounded separately.